**Q: What's the syntax for attaching External Storage to an `anthropic_beta_workspace`, and for undoing it later?**

Both go in the `inference_data_privacy` block of the Anthropic Terraform provider's `anthropic_beta_workspace` resource. To attach, give the member an `external` value with the storage ID:

```terraform
safeguards_storage = { external = { external_storage_id = "estrg_..." } }
```

`transcripts_storage` takes the same form, and you can set either member alone. To detach, set the member to `{ internal = {} }`:

```terraform
safeguards_storage = { internal = {} }
```

With zero data retention, set `safeguards_storage` to `{ none = {} }` instead. Neither operation is immediate: an attach or a detach takes effect some time after the apply.